Throughout a long chain of tool calls, Claude Sonnet 5 keeps the user informed with regular updates of higher quality. Agent prompts written earlier may still contain an instruction that counts tool calls and demands a summary, along the lines of "After every 3 tool calls, summarize progress." Given the model's built-in user-facing progress updates, developers can try taking that interim-status scaffolding out of the prompt.